Cleaning up a shared setup script, a DevOps engineer called Beatriz finds a line that nobody remembers adding. It sets `CLAUDE_CODE_OPUS_4_6_FAST_MODE_OVERRIDE`. She would like to delete it but fears that Claude Code will behave differently for the whole team.

On current releases the line does nothing. Claude Code 2.1.160 (June 2, 2026) removed `CLAUDE_CODE_OPUS_4_6_FAST_MODE_OVERRIDE`, and the environment variable became a no-op, meaning that setting it has no effect.

Beatriz first checks which version the team's machines run:

```
claude --version
```

Where the answer is 2.1.160 or later, she can delete the line without changing how Claude Code behaves. A colleague who sets the variable on such a version and sees no difference is observing the same removal.